A folder of CSVs, filled by scheduled exports, can drive eleven out of twelve atomic skills in Anthropic's manufacturing plugin with no connectors set up. The plugin's README describes such exports as "the designed path, not a fallback", and says that connectors only add freshness. A live CAD connection is required for just one skill, `design-space-explore`. This export-first design belongs to Claude for Manufacturing.